Stopped `shs-*` sandboxes accumulate in `openshell sandbox list` by design in the claude-quickstarts `openshell/` demo. Stopping a session's NVIDIA OpenShell sandbox keeps `/workspace` for that session's next message, and nothing removes the sandbox afterward. This command deletes all of them, including running ones, along with their decision logs, so it should be run when no session is live:

```
openshell sandbox delete $(openshell sandbox list --selector app=shs-openshell --names)
```